Dana's email agent for a design studio saves whatever it learns into one loose JSON blob. Invoice totals and to-do items end up side by side, and a misspelled field name went unnoticed for a week.

The email-agent demo in anthropics/claude-agent-sdk-demos addresses both problems in its UI State and Components Specification, a TypeScript design for persistent data called UI state. Every state instance has a state ID, a unique identifier such as `"financial_dashboard"` or `"task_board:session123"`. Every instance also holds data, a strongly typed object that conforms to the type of its template, the TypeScript definition for that kind of state.

Dana would split the blob in two. The money goes under `"financial_dashboard"` with its own type, and the to-do items go under an ID like `"task_board:session123"`. Each object then has a declared shape to conform to.